**Q: Why does Anthropic analyze usage data at all? I'm new to this and trying to understand what they get out of it.**

Anthropic has two stated goals for this analysis. The first is insight into the real-world impacts of AI systems, and the second is insight into the usage patterns of its own products. The analysis is aggregated and privacy-preserving: it is meant to produce those insights while rigorously maintaining user privacy and keeping sensitive information confidential. Clio is one example of this approach. It is the system that lets Anthropic see important trends and behaviors across its products without compromising individual privacy or customer confidentiality. A different version of Clio serves safety work, and its results can be linked to individual accounts by a small number of authorized staff.